Two clients bring an agency the same request: make our step-by-step automation better without much more spending. A car-wash chain is contractually tied to a non-Claude model for running its booking flows. A stationery shop runs order handling on a model that is plainly weak at the job.

Both match documented exceptions in an eval-driven cost-reduction search for Claude-powered apps, where teams of models usually lose to one strong model. Each exception depends on the executor, the model that carries out the work.

- **Executor constrained to be cheap or non-Claude (the car wash):** one up-front plan call by the strong model, with zero mid-run interaction, can pay.
- **Executor genuinely weak (the shop):** advisors pay below the lead's tier, with a floor.

Either case justifies a task-shape preflight, and the design is still measured on the client's eval against the model×effort frontier.